Two decisions are open on the design document for a scholarship-finder service: which Claude model will click through university funding pages, and whether to build the agent on Managed Agents.

The second question has a firm answer. Browser use, the tool declared as `{"type": "browser_toolset_20260801"}` that lets Claude drive a browser the application runs, isn't available in Managed Agents. The team should plan on Claude API requests that include the tool, with its own application running the browser.

For the model, these support browser use:

- Claude Opus 4.8 and later
- Sonnet 5 and later
- Haiku 5.5
- Fable models
- Mythos models

An Opus version before 4.8 or a Sonnet version before 5 falls outside that list. No beta header is required for the tool.